**Acknowledge first, then process organization events**

Validating an encryption key or looking up a bucket can take time, so a receiver should do that work only after it has answered Anthropic. The endpoint has 5 seconds to reply, and the reply must carry a `2xx` status. A `404`, a `500`, or silence each counts as a failed delivery attempt. This deadline applies to all deliveries to organization webhook endpoints, a beta feature of the Claude API.